**Q:** Claude Desktop's `main.log` has `[SSH] Whether conversations on <host> may be resumed here:` ending in `no_claude_code`. Does that mean Claude Code is gone from my Linux host and I need to reinstall it?

**A:** That isn't what the word reports, and the step to take is simply to try again. On a Linux or macOS SSH host, `no_claude_code` belongs to a group with `lost` and `launcher_file_not_told`. These results mean that the connection dropped, or that the host hadn't yet said which Claude Code or which launcher it has. Retry in Claude Desktop, then read the newest matching log line if resuming is still refused.